# Model names and deployment names in Claude Code on Microsoft Foundry

On Microsoft Foundry, Claude models are served through deployments. You create them inside a Foundry resource, for Claude Opus, Claude Sonnet and Claude Haiku, and you give each one a name. The Claude Code CLI sends a model name with its requests, and that name needs to match one of the deployments in the resource.

A mismatch can surface under three different messages:

* `DeploymentNotFound`
* `There's an issue with the selected model`
* `The model <model> is not available on your foundry deployment`

Each of them can indicate that the name Claude Code sent corresponds to no deployment in your Microsoft Foundry resource. The wording is "can" because a mismatch is a possible meaning of these errors, so compare the names before treating it as the cause.

The mismatch has two sides, and you may repair either one. On the Claude Code side, set or pin the model to the name of a deployment that already exists. Pinning means assigning the deployment name to the matching variable, such as `ANTHROPIC_DEFAULT_SONNET_MODEL` for a Sonnet model. This example uses a deployment named after its model ID:

```bash
export ANTHROPIC_DEFAULT_SONNET_MODEL='claude-sonnet-5'
```

On the Azure side, create the deployment that is missing.

Unpinned aliases are one route to this problem. Without pinning, `sonnet` and `opus` resolve to Claude Code's built-in default for Microsoft Foundry, which may not yet be available in your account. If the resource has no deployment for that default, Claude Code switches to an older model or the request fails.